**Ops question: we sometimes force-kill self-hosted Claude Managed Agents workers during deploys. Does that leave anything on disk?**

It can. While serving a session that attached a memory store, the worker keeps a working copy of the store under `/mnt/memory/`. Normally it deletes the copy upon finishing with that session. If the worker exits without running its teardown, the files stay where they are. Three related jobs are yours in this beta feature: clearing out leftover copies, setting the permissions on `/mnt/memory/`, and isolating sessions from each other when they share a filesystem. A cleanup step for stale copies is worth adding to your deploy routine.